An invoicing agent on the Claude API that asks Claude to add up line items, reformat a date and fetch a tax rate by region code spends model calls on jobs that application code can finish alone. Arithmetic, format conversion and keyed lookups need no model at all. Moving them into code leaves fewer calls in the loop, and a loop with fewer calls ends sooner. The lever is known as taking steps off the model.